"Process this data" was the whole trial message that Hannah, a freelance bookkeeper, gave her agent to check a new Agent Skill. The agent returned something, and she had no way to judge whether it was right.

Prompts like that are too vague to test anything useful. In Agent Skills evals, the structured tests of a skill's output, test prompts should use realistic context, because real users mention file paths, column names and personal context.

A better prompt reads: "there's a csv in my downloads called customers.csv, some rows have missing emails — can you clean it up and tell me how many were missing?" It names a file, a location and a specific problem. Hannah can pair it in `evals/evals.json` with the expected output "A cleaned CSV with missing emails handled, plus a count of how many were missing."